Farmers consult a crop-advice service from a web page at home and by text message in the field. When a conversation moves to text message, answers must get much shorter, yet the long agronomy prompt and earlier turns should keep coming from the cache. The service runs on Claude Opus 5.5.

A mid-conversation system message in the Claude API does this. The cached `system` block is sent byte-identical, and the new operator instruction is appended as the final entry:

```json
"system": [{"type": "text", "text": "<stable core>", "cache_control": {"type": "ephemeral"}}],
"messages": [
  ...history,
  {"role": "user", "content": "..."},
  {"role": "system", "content": "Terse mode enabled - keep responses under 40 words."}
]
```

Nothing ahead of the instruction changes, so the cached prefix survives. The message's content is text-only. Claude Opus 5.5 takes it without a beta header, provided the platform in use supports the feature.